**Q: So if I follow, claude-for-msft-365-install only gets the add-in into our tenant, and the actual finance workflows come from the other plugins in the repo?**

That's right. In the anthropics/financial-services repository, claude-for-msft-365-install is separate from the agents and vertical plugins. The README describes it as "the on-ramp that gets the add-in deployed in a tenant."

Its job is provisioning the Claude Microsoft 365 add-in, through which a firm runs Claude inside Excel, PowerPoint, Word and Outlook. Once the add-in is deployed, the agents and skills of Claude for Financial Services are what runs inside it. Agents are the self-contained plugins that own a workflow end to end, and skills are the domain methods that Claude draws on automatically when relevant.